Someone who has an idea for a game and wants it as a Windows program, an Android app or a web page to send to friends can start from a description of that game. A plugin in the Claude marketplace is listed for this purpose, and its listing claims that the described game gets finished in Godot in one of those three formats. The plugin is called Godot Game Design.